A dog-walking scheduler's chat feature looked twice as fast after a prompt edit, then looked slower the next afternoon. The developer had timed whatever messages were handy, from whichever machine was nearby, sometimes right after hours of idleness.

Timing a latency change on the Claude API takes four conditions:

1. The current and changed setups run in the same run, interleaved. An earlier number is no baseline, since latency varies with traffic load and time of day.
2. Both handle the same tasks.
3. The client sees what production sees.
4. The prompt cache is warm.

For the scheduler, that means a fixed set of booking requests, alternated between old and new prompts, sent from a production-like client once the cache is warm. Answer quality is checked separately, on the project's eval.